Being able to use customer-managed encryption keys usually means a Claude API organization already has the organization webhooks beta, with one exception that comes first: if HIPAA readiness is enabled, the organization can't use the feature at all. An organization in neither situation, such as one with customer-owned storage alone, has to contact its Anthropic account team and ask. Until the feature is turned on, its requests for organization webhooks, the events Anthropic sends to a registered URL, come back as `404`.